For an internal study of its chess coaching app, a developer wants to save the wording of every tip that a second model gives the coaching agent, then compare those tips with what the agent did next.

In Claude Managed Agents (beta), the second model is an advisor, and a client can read its advice only if it is a plaintext advisor such as `claude-opus-4-8`. That choice constrains the agent: it is valid only when the agent's own model is `claude-opus-4-8` or below. An agent on `claude-opus-4-8` can use:

```json
"advisor": {"type": "enabled", "model": "claude-opus-4-8"}
```

Agents on Claude Opus 5 and later, Claude Sonnet 5.5 and later, Claude Fable 5.1 or 5.2, or Claude Mythos 5.1 or 5.2 pair only with redacted advisors. For them the agent reads the advice server-side and the client sees `[{"type": "redacted"}]`, so the tips cannot be saved as text.